Running pyvar's 55 credit-risk functions against the live pyvar.com API is the job of one skill in the Claude plugin marketplace on claude.com. It comes packaged inside the plugin called Pyvar Credit Risk, and the skill's own name is `pyvar-credit-risk`. Its listing is specific that the calls go to the live API at pyvar.com.